Source files, build scripts and documentation can all fall under a font's license when the Copyright Holder(s) release them under it and clearly mark them that way. The SIL Open Font License 1.1 calls that set of files the "Font Software". For the collection of those components in the form distributed by the Copyright Holder(s), it uses the term "Original Version". Both definitions appear in the license text in the third-party notices of anthropics/skills, Anthropic's skills repository.